**Q: I'm already halfway through a conversation with Claude. Can I switch how connector tools get loaded without starting over? I don't see the option names from Settings anywhere in the chat.**

Yes, and the names differ inside a chat. Select **+** in the message box, find **Tool access** under **Connectors** or under **Plugins > Connectors**, and select an option. **Load tools when needed** is the in-chat name for **Only when a chat needs them**, where Claude searches for a tool when your request calls for it. **Tools already loaded** is the in-chat name for **At the start of every chat**. Your choice applies to that chat. Outside a project it also becomes your **Connectors in new chats** setting, and in a project it can too.